**Claude Design: what it makes and where a design begins**

Claude Design builds clickable prototypes from a description. A person explains a feature in a conversation, and Claude produces something the team can open and try. A feature idea is easier to judge once people can click through it, which is the reason to make one. When Claude has the team's design system (the colors, type and components of the product, kept together in Claude), it assembles the prototype from the product's own parts, such as the real buttons and forms.

There are three starting points, so a design can begin wherever someone already works with Claude:

1. **Any conversation**, on the web or in the desktop app. Asking for a prototype, a mockup or a set of screens is enough.
2. **The sidebar.** Open Artifacts, pick Design under "Make something new", and describe the design in the conversation that opens.
3. **Claude Code, inside a repository.** The request is phrased the same way, and Claude can additionally read the product's code there.

The result appears next to the conversation on a canvas, a workspace that can be panned and zoomed. Every screen occupies its own artboard on that canvas. A request that maps a plan upgrade from the dashboard through plan comparison, payment and confirmation therefore puts each of those screens on a separate artboard.

Claude Design stores the design under Artifacts. Until the person who created it shares it, other people can't open it, so a teammate who needs to try the prototype has to wait for that step.